A team lead at a travel agency has an afternoon to decide how her developers should pull structured details from hotel descriptions with Claude on Amazon Bedrock. She wants a rough sense of what the quick method gives up compared with the thorough one.

The quick method is the flexible `to_json` approach: one generic tool that accepts any object, with the fields described in the prompt. According to the "Claude with Amazon Bedrock" course, it gives about 90% of the quality of a dedicated schema with 10% of the setup work. That suits most use cases that need structured extraction without the overhead of managing schemas, including simple hotel descriptions.

A dedicated schema remains the better choice for critical production tasks, complex nested structures and work that needs the highest possible accuracy.